The request size restriction on Claude vision concerns the whole Messages API request that carries images, and it is noted as lower on three platforms: Amazon Bedrock, Amazon Bedrock (bedrock-runtime), and Claude Models on Google Cloud (Google managed). It differs from the per-image limit, which caps one picture at 5 MB in base64-encoded form. That second limit is noted only for the two Bedrock platforms, and the Google managed offering's conditions do not include it.